# Decision guide: JWT library or `decode-token` for Claude Code session tokens

Sessions in a Claude Code self-hosted environment (public beta on Team and Enterprise plans) carry a signed token in `CLAUDE_CODE_SESSION_ACCESS_TOKEN`. Where your code runs decides how to verify it.

**A service on your network uses a JWT library.** Reject values lacking the `sk-ant-cc-` prefix, strip it, verify the remainder, and check the role. `EXPECTED_POOL_ID` is your `ccpool_...` environment ID. In Node.js with `jose`, where `jwt` is the stripped value:

```typescript
const JWKS = createRemoteJWKSet(
  new URL("https://api.anthropic.com/v1/code/.well-known/jwks.json")
);
const { payload } = await jwtVerify(jwt, JWKS, {
  issuer: "ccr",
  audience: EXPECTED_POOL_ID,
  algorithms: ["ES256", "ES384", "ES512"],
});
if (payload["ccr:role"] !== "session_worker") {
  throw new Error("token is not a session_worker token");
}
```

In Python with PyJWT, where `token` is the stripped value:

```python
jwks = PyJWKClient("https://api.anthropic.com/v1/code/.well-known/jwks.json")
signing_key = jwks.get_signing_key_from_jwt(token)
payload = jwt.decode(
    token,
    signing_key.key,
    algorithms=["ES256", "ES384", "ES512"],
    issuer="ccr",
    audience=EXPECTED_POOL_ID,
)
if payload.get("ccr:role") != "session_worker":
    raise ValueError("token is not a session_worker token")
```

Services can't verify the default token of a session behind a self-hosted Agent Proxy; register the runner directly for that.

**A wrapper script can skip the library.** Wrappers run inside the session before Claude starts and can call the runner binary's `self-hosted-runner decode-token`. It takes the token from a positional argument, from `CLAUDE_CODE_SESSION_ACCESS_TOKEN`, or from piped stdin, in that order. It then strips the prefix, verifies the signature against the JWKS endpoint, checks expiry, and prints the claims as JSON.

**The two are not equivalent.** The library code enforces `iss`, `aud`, and `ccr:role`, while `decode-token` checks none of the three. A wrapper whose auth decision depends on them must compare them from the printed JSON.

**Offline inspection is a separate case.** When keys can't be fetched or verification fails, `decode-token` writes the reason to stderr, outputs no claims, and exits with code 1. Reserve `--no-verify` for inspecting a token offline when the JWKS endpoint is unreachable.